**We're moving a service to a second AWS account this afternoon. Will the Claude resumption tokens that Bedrock gave the old account still work from the new one?**

No. A resumption token, which the Resumable Messages beta (header `resumption-2026-10-08`) returns so that you can continue a stopped turn, has a limited scope. The general rule is that only the organization and workspace that received the token can use it. On Amazon Bedrock, both `bedrock-mantle` and `bedrock-runtime`, the AWS account takes the place of the organization and the workspace. Resume any open turns from the account that received their tokens.

An `available_on_other_model` token has one further limit: it is also bound to the platform, so it can't be sent to a different platform from the one that returned it.